New to a ferry-ticketing company, a developer is told to "get the Claude calls into whatever we already pay for." He needs a list to check against the company's existing tools.

The feature is OpenTelemetry tracing, which records Messages API requests, tool uses and Managed Agents sessions. Anthropic's 19 partners are Amazon CloudWatch Omni, Arize AI, Braintrust, Databricks, Datadog, Dynatrace, Elastic, Grafana Cloud, Honeycomb, Langfuse, LangSmith, Mixpanel, New Relic, PostHog, Pydantic Logfire, Raindrop, Sentry, Snowflake and Splunk. A tool missing from the list still works if it accepts the OpenTelemetry Protocol (OTLP).

With a match found, he can install the Anthropic SDK and register a tracer provider, or have an Admin add a destination in the Claude Console or with the Admin API. Destinations belong to API tracing, supported on the Claude API, Claude Platform on AWS and Claude Models on Google Cloud (Anthropic managed).